**Reference: the 12 tools of the Planday integration for Claude**

Planday's early-access integration for Claude provides 12 tools, the named operations through which it works with a Planday account. They are easiest to learn beside the integration's four core capability areas, which are Scheduling, Employees, Absence and Compliance.

| Capability area | What the area covers | Related tools |
|---|---|---|
| Scheduling | View, create, assign and publish shifts by department, employee or date | `list_shifts`, `create_draft_shift`, `assign_shift`, `publish_draft_shifts`, `approve_shift_swap` |
| Employees | Look up staff groups, roles and department structures | `list_employees`, `list_departments` |
| Absence | Check live leave balances and review policies | `list_absence_accounts`, `list_absence_policies` |
| Compliance | Check working-time rules on a schedule | `list_working_time_rules`, `get_working_time_rule` |

The table accounts for 11 tools. The twelfth is `profile`.

Shifts have the largest group, with five tools. Four of their names echo the verbs of the Scheduling area: `list_shifts` for viewing, `create_draft_shift` for creating, `assign_shift` for assigning and `publish_draft_shifts` for publishing. The fifth is `approve_shift_swap`.

The other three areas have two tools apiece. Staff lookups use `list_employees` and `list_departments`. Absence is handled by `list_absence_accounts` and `list_absence_policies`. Working-time rules have one tool with a plural name, `list_working_time_rules`, and one with a singular name, `get_working_time_rule`.

Across the set, six names begin with `list_` and one begins with `get_`. Four more begin with `approve_`, `assign_`, `create_` or `publish_`, and all four of those concern shifts.